A manual transaction appears in the TRES Finance ledger whenever a reevaluation, an adjustment to the fair market value of inventory lots, is created; it stands for that adjustment. Under the tres-cost-basis skill of the TRES Finance plugin for Claude Code, Claude must get the user's confirmation before every creation and tell them the ledger entry is added. The manual transaction is taken out of the ledger together with its reevaluation when Claude runs `deleteReevaluation` with the `reevaluationId`.

```graphql
deleteReevaluation(reevaluationId: $reevaluationId) {
  status
}
```